**Finding the outcome of a parent-organization join proposal**

When an organization is proposed to join a parent organization, the decision on that proposal, whether approval or rejection, is logged in the Claude Compliance API feed (GET `/v1/compliance/activities`). Read `approved` for the true-or-false result. To identify the proposed organization, prefer `incoming_organization_uuid` over the deprecated `incoming_organization_id`; each is unset on events recorded before it existed. Both outcomes use a single activity type, `org_join_proposal_decided`.